**My goal got cleared and the warning has `(disk full)` in it. What does disk space have to do with `/goal`?**

The link is your login. When Claude Code manages its own credentials and the disk is too full for it to renew your claude.ai login, the turn fails on an error that only you can fix. Claude Code then clears the active goal, the completion condition you set with `/goal`. The warning opens with `Goal cleared after an unrecoverable error` and shows `(disk full)` as the cause.

Free up space on the disk that holds the Claude Code config directory, since that is the one that matters here. Afterward, set the goal again with `/goal <condition>` so Claude continues.